**Interview practice: reasoning about a slow Claude API agent**

*"An agent takes too long. Which number do you look at first?"*

The duration of the whole task. For one response, the time until completion is called time to finish, or TTLT by some people. An agent makes several calls, so the wait that matters covers every call in the loop and everything between those calls.

*"How would you organize the possible fixes?"*

With the approximation task time = calls × time to first token + output tokens ÷ output speed + everything else. It yields five routes: fewer calls, a shorter time to first token, fewer output tokens, faster output and less time outside the model.

*"The agent's visible messages are short. Can you rule out the output term?"*

No. Thinking tokens are output tokens, displayed or not, so short visible text does not prove a small token count. Thinking is also included in output speed (OTPS, tokens per second), the rate at which a response arrives between its first and last token.

*"A colleague restructures the loop to cut calls. Is that a win?"*

Not yet. A loop change can move seconds either way, making the task shorter or longer, which is one reason no latency lever on the Claude API is considered free. I would time both versions and check quality on the project's eval.

*"Then what is the equation for?"*

It sets the order of investigation. Being first-order, it cannot deliver a verdict: a prefetch that delays the first token, or a smaller model that finishes later, appears only in measurement.